Browsing base models, getting recommended hyperparameters, launching an AutoScientist training run and monitoring runs are the fine-tuning tasks behind five tool names: `list_training_models`, `recommend_autoscientist_hyperparameters`, `create_autoscientist_run`, `get_autoscientist_run` and `list_autoscientist_runs`. Claude can call them once a user adds the Adaption plugin from the Claude marketplace and signs in with an Adaption account.